**Could someone show me a realistic MCP resource object for a file, with the annotations filled in? I learn faster from real JSON.**

Here is a `Resource` for a project README, following the Model Context Protocol (MCP) 2026-07-28 schema:

```json
{
  "uri": "file:///project/README.md",
  "name": "README.md",
  "title": "Project Documentation",
  "mimeType": "text/markdown",
  "annotations": {
    "audience": ["user"],
    "priority": 0.8,
    "lastModified": "2025-01-12T15:00:58Z"
  }
}
```

`uri` and `name` are the required fields. `title` is the label for people, and `mimeType` marks the file as Markdown. Inside `annotations`, `audience` names who the data is intended for. `priority` describes importance, where 1 means most important (effectively required) and 0 means least important (entirely optional). `lastModified` is an ISO 8601 timestamp of the last modification.